A geneticist complains at every lab meeting that his screens begin with exact changes and end with vague results. He treats this as a nuisance to work around.

Intuition Pump #2 in the scientific-problem-selection skill, from Anthropic's Bio-Research plugin, would have him treat it as a project. This ideation prompt, "Identify Technology Limitations," says that the fundamental limitations of the technologies one uses are opportunities. His complaint is among its examples: genetic screens have precise input but imprecise output, which points to developing high-dimensional readouts. In the other examples, microscopy's diffraction limit points to super-resolution microscopy, DNA synthesis being unable to make complete genomes points to assembly methods, and single-gene knockouts in complex networks point to combinatorial perturbation methods. The user is asked, "What technology limitation frustrates you most? How might you turn that limitation into an opportunity?"